**Q: My parser reads `previous_value` and `current_value` on every Cowork toggle in the compliance feed. It works for Cowork Agent but finds nothing for Auto mode. Why?**

Those fields don't exist on that activity. In the Claude API's `GET /v1/compliance/activities` feed, `org_cowork_agent_enabled` and `org_cowork_agent_disabled` have `previous_value` and `current_value`, but these six Cowork types do not:

- "Act without asking" mode: `org_cowork_act_without_asking_mode_enabled`, `org_cowork_act_without_asking_mode_disabled`
- "Auto" mode: `org_cowork_auto_mode_enabled`, `org_cowork_auto_mode_disabled`
- In-app browser pane: `org_cowork_browser_pane_enabled`, `org_cowork_browser_pane_disabled`

They carry only `type`, `actor`, `id`, `created_at`, `organization_id` and `organization_uuid`. For these activities, the `_enabled` or `_disabled` ending of `type` tells you which way the setting was switched.